Kofi, a QA engineer, hand-tuned Claude's notes on how to write test inputs, reran his notebook cell, and worried that a fresh reply would wipe out his changes.

The Claude Cookbook recipe "Generate synthetic test data for your prompt template" guards against that in Python. Claude's reply from the Claude API, stored as `result`, can include a plan inside `<planning>` tags that describes what realistic inputs look like. The recipe captures it like this:

```python
import re

planning_match = re.search(r"<planning>(.*?)</planning>", result, re.DOTALL)
if planning_match and not planning_text:
    planning_text = "<planning>\n" + planning_match.group(1).strip() + "\n</planning>"
```

The matched text is stripped, wrapped in `<planning>` tags again and saved as `planning_text`. The condition `not planning_text` means saving happens only while no plan is set, as on the first run where it is `None`. Kofi's edited plan stays untouched on later runs.